The Video SDK iOS Reference Map in the Zoom plugin for Claude, a partner-built plugin in the GitHub repository anthropics/knowledge-work-plugins, rests on two documentation anchors. One is the integration docs for the Zoom Video SDK on iOS, at https://developers.zoom.us/docs/video-sdk/ios/. The other is the API class index, at https://marketplacefront.zoom.us/sdk/custom/ios/annotated.html. Both addresses appear under the file's "Docs anchors" heading.